**Replacement operator service account: setup after an archive**

A replacement operator service account restores billing for a Linked billing (beta) app whose operator was archived. With customers already unlinked in the Claude Console:

1. Create another service account and its federation rule. It must be a member of the app's default workspace.
2. On **Client authentication**, click **Change** under **Operator service account**, select it, and click **Change service account**.
3. Authenticate the back end as it, and wait a few minutes.
4. Have each customer link again with their existing user profile.
5. Store the new connection ID and OAuth tokens over the earlier ones.